A marine biologist starting a new project wanted one place that held papers, the links between them and the people who wrote them, without paying for access. She had been checking several catalogues and losing track of who had cited whom.

OpenAlex addresses this need. According to its Claude marketplace listing, OpenAlex is a free, open index of the world's scholarly research. It covers more than 250 million works, which include journal articles, preprints, books and datasets, together with the citations that connect them. It also holds 100 million+ author profiles, each linked to the institutions, journals, funders and topics behind the work. A connector on the marketplace lets Claude search this index, so the biologist can add it to Claude and ask about papers, citations and authors in one conversation.